**Can I change where the Python orchestration mode example keeps its journal file without editing the code?**

*I run several experiments from one directory, so I'd like a separate path for each.*

Yes. Anthropic's orchestration mode example for the Claude API reads the path from the `ORCH_JOURNAL` environment variable. When that variable is unset or empty, it falls back to `orchestration_journal.json`:

```python
JOURNAL_PATH = os.environ.get("ORCH_JOURNAL") or "orchestration_journal.json"
```

Give each experiment its own `ORCH_JOURNAL` value before launching it. The model and request timeout are different: they are plain constants in the file, so changing them means editing the code.

```python
MODEL = "claude-opus-5-6"
REQUEST_TIMEOUT_SECONDS = 600
```